A sales director wants a firm price for a long-standing customer who described a part in an email and sent no drawing. The estimator has already approved the model built from that description, so the director assumes the number can be firm, or that he can override the label.

Neither works in the claude-for-manufacturing plugin. Under its geometry estimate contract, when `geometry_path` is `A` (text specs, no drawing) or `origin` is `built_from_text`, the `quote-build` skill produces a ROM, a rough estimate, and never a firm quote. A yes at Gate 3, the estimator's review, does not make it firm, and an override does not either. The internal sheet labels the figure ROM. The customer document calls it a budgetary estimate and says nothing about how it was estimated.